Three people at a wedding-planning marketplace share one job: linking the company's cloud bucket to its Claude workspaces. One writes cURL, one uses a command-line tool, and one codes in Python. They wonder whether each approach needs its own kind of login.

It doesn't. They are configuring customer-owned storage in Enterprise Frontier Safeguards (EFS, currently in beta), which keeps Sealed Safety Data in a bucket in the company's own cloud account. Through the Admin API, cURL, the `ant` CLI, and the Python SDK all take the same credential: an access token with the `org:admin` scope. The account behind that token must also have the admin role.

Only the delivery varies. With cURL, the token goes in an `authorization: Bearer` header. The CLI and SDK read it from `ANTHROPIC_AUTH_TOKEN`, as long as `ANTHROPIC_API_KEY` is unset.